**Are my own tools sandboxed too?**

*I'm adding a custom refund tool to my agent. I figure it executes in the sandbox with everything else and gets the same protection?*

It doesn't. Custom tools in Claude Managed Agents (beta) run in your application, not in the sandbox. Your code is what limits them.

The tool's permission policy counts as a limit only if your code acts on each call's outcome. If the refund handler issues refunds without regard to that outcome, the policy is not limiting the tool. The Managed Agents security settings do not secure custom tools, so the checks around the refund logic have to be in your application.